Each morning an operations assistant wants a list of custodian notices still needing attention for a household, without opening any of them.

The Schwab tool `schwab-as-list-alerts` serves this purpose. It gives each alert's subject, type, priority, status, reply type and date. The Schwab read rules in Anthropic's Claude for Financial Advisors plugin say that this is all a read needs.

The rules also define "open." An alert is open when its status is New or when its reply type asks for action. Either condition is enough, so an alert with another status still belongs on the assistant's list if its reply type asks for action.

The service-request status feed is a further resource. It only reads, so the rules allow Claude to use it.